Two agents at a museum ticketing company get the same kind of small patch to their delegation settings. One keeps everything else intact. The other, which oversees group-booking helpers, comes back with several settings reset.

The block type explains the difference. In Claude Managed Agents (beta), the `multiagent` field holds an agent's settings for handing work to other agents. Merging happens only when the stored block and the update both have the `multiagent_20261001` type. As soon as either side has the `coordinator` type, the update overwrites the entire stored block, and whatever it leaves out takes its default.

The group-booking agent had a stored `coordinator` block, so the partial patch replaced it. The fix is to read the agent, build the complete block with every setting worth keeping, and send that. The same care applies when moving an agent to or from `coordinator`.